A marketing agency's reporting app needs Claude to produce slide decks and also to follow the agency's own campaign-review workflow. The developer expects to write two integrations, one for Anthropic's ready-made capability and another for the in-house one. On the Claude API a single mechanism covers both.

Agent Skills are packages of instructions, metadata and optional resources that Claude uses when relevant. The Claude API supports the pre-built ones from Anthropic as well as custom ones you create, and the two kinds work identically. In a Messages API request, you list every Skill in `container.skills`, giving each entry a `type` and a `skill_id`. The agency adds one entry for the pre-built PowerPoint Skill, whose `skill_id` is `pptx`, and another for its uploaded review Skill. The request must also include the code execution tool, whose container the Skills run in.